**Archiving a transcript before the Agent SDK compacts it**

Long conversations in the Claude Agent SDK get compacted: older messages are replaced with a summary, either automatically or when `/compact` is sent as a prompt. Keeping a complete copy of the transcript calls for code that runs ahead of that summarizing step. A hook, which is a callback fired at a specific point of the agent loop, provides that opportunity. The one to use is `PreCompact`, offered in Python and in TypeScript.